A remodeling contractor has crews on three houses and receives one supply invoice for USD 3,400. Nothing on it says which materials went to which site.

Dividing by three and coding USD 1,133 to each job is the bad example in the ap-processor skill, the accounts-payable skill of Anthropic's Small Business plugin. When the division among open jobs is unknown, the skill has Claude do three things instead: code the whole amount to the most likely job, flag it as unsplit, and ask the owner.

The reason shows up later. Three months on, when the owner is trying to work out why a job lost money (the skill's example is "the Maple St job"), an invented allocation cannot be told apart from a real one. As the skill puts it, "A flagged single coding gets fixed. A tidy fake split never does."